**The `memory_versions` collection and its three operations**

`/v1/memory_stores/{memory_store_id}/memory_versions` holds the memory versions of a store in Claude Managed Agents (beta): immutable per-change snapshots meant for auditing and rollback. Three operations live there.

| Operation | Request |
| --- | --- |
| ListMemoryVersions | `GET /v1/memory_stores/{memory_store_id}/memory_versions` |
| GetMemoryVersion | `GET /v1/memory_stores/{memory_store_id}/memory_versions/{version_id}` |
| RedactMemoryVersion | `POST /v1/memory_stores/{memory_store_id}/memory_versions/{version_id}/redact` |

The first lists snapshots from newest to oldest, the second adds a snapshot's full `content`, and the third clears its text-related fields. All of them use the beta header `agent-memory-2026-07-22`.